# Decision guide: picking an organization activity type in the Compliance API

The `activity_types[]` query parameter of GET `/v1/compliance/activities` filters the Compliance API activity feed by type, and it cannot be combined with `exclude_activity_types[]`. The question you are asking determines which type to pass.

**Did the rule on creating new organizations change?** Use `org_creation_blocked` and read its optional `reason`. The value "blocked" marks the point when the organization began preventing users with an email address at one of its verified domains from creating new organizations, and "unblocked" marks the point when it stopped doing so.

**How far did a data export get?** Choose among three types: `org_data_export_started` for the start, `org_data_export_completed` for completion, and `org_data_export_accessed` for access to or download of the export file.

**Were inference data residency settings edited?** Filter on `org_data_residency_updated`. Each object in its optional `updates` array has a `type` of `"allowed_inference_geos"`, `"default_inference_geo"` or `"unspecified"`, plus optional `previous_value` and `current_value` strings for the values just before and just after the change.

**Is this about deleting an organization?** Two types apply, and they mean different things. `org_deletion_requested` shows that someone asked for the organization to be deleted. `org_deleted_via_bulk` shows that the organization was deleted through a bulk operation.

**When was directory sync switched on?** The type is `org_directory_sync_activated`, which records that organization directory sync was activated.